Checking whether a domain is available, buying one, creating a managed domain and adding a DNS record each have a tool of their own in one email marketing plugin for Claude, as do creating and deleting a webhook:

```
migma_check_domain_availability
migma_buy_domain
migma_create_managed_domain
migma_add_dns_record
migma_create_webhook
migma_delete_webhook
```

These domain and webhook tools are part of Migma, which is listed on the Claude marketplace.